**Q: What should I have ready before starting the Claude for Teachers setup for my district?**

Gather four things before you set up a Claude for Teachers organization for a US K-12 school or district:

- Your school or district email address.
- A document showing your role, such as an employee ID.
- Access to your domain's DNS records.
- Access to your identity provider.

The last two come up in later steps. You verify your email domain by publishing a DNS TXT record, and you connect the identity provider when you set up single sign-on (SSO) and automatic account creation.